**Q: One of my MCP tools runs a data import that outlasts the normal MCP tool timeout. Does Claude Managed Agents have a way to let it run while the agent does something else?**

Yes, MCP Tasks. An MCP server can run a call as an MCP Task, which can last longer than the usual time limit for an MCP tool, up to 24 hours. The agent can do other work meanwhile, and the script that made the call gets the result when the task ends. The requirements in the Managed Agents beta are:

- The session has async tools.
- The MCP server supports the MCP Tasks extension.
- The MCP server supports protocol version `2026-07-28`.

The MCP server determines which calls become MCP Tasks, so it decides whether the import runs as one.